Anthropic's legal summarization estimate prices one job on two models: 1,000 sublease agreements, each 300,000 characters long. Claude Opus 5.5 totals $556.00 USD, made up of $432.00 for input and $124.00 for output. Claude Haiku 5.5 totals $61.75 USD at its long-prompt prices (the rates for prompts over 100,000 tokens), made up of $54.00 for input and $7.75 for output. Output length varies by document and from run to run, so actual cost might differ.